After a long evening of edits to the Anthropic SDK for Python, Chiara, a data engineer, suspects her code doesn't match the project's style. She wants to check it and, ideally, avoid cleaning up by hand.

The anthropics/anthropic-sdk-python repository uses ruff both to lint and to format its code, and CONTRIBUTING.md lists a script for each job. To lint:

```sh
$ ./scripts/lint
```

To format the code and fix all ruff issues automatically:

```sh
$ ./scripts/format
```

The two scripts serve different purposes: the first lints, and the second formats and applies fixes. Chiara runs `./scripts/format` to tidy her changes and then `./scripts/lint` to check the result before she submits her work.